The makers of a coding assistant let some customers opt into quicker responses, and the product manager wants to know what share of tokens goes through that option. The engineer was about to add a custom counter. For Claude Console organizations, the legacy Usage and Cost API already separates fast mode from standard usage through the `speed` dimension of its usage endpoint. Grouping by it puts the two side by side:

```bash
curl "https://api.anthropic.com/v1/organizations/usage_report/messages?\
starting_at=2026-02-01T00:00:00Z&\
ending_at=2026-02-08T00:00:00Z&\
group_by[]=speed&\
group_by[]=model&\
bucket_width=1d" \
  -H "anthropic-version: 2026-10-21" \
  -H "x-api-key: $ANTHROPIC_ADMIN_KEY"
```

To report on fast mode alone, the engineer uses the filter `speeds[]=fast`. The filter name is plural, and its valid values are `standard` and `fast`. The header carries an Admin API key.